The Data Engineering plugin, listed in the Claude plugin marketplace, lets users query their data warehouse in natural language to answer business questions. It can also profile tables, check how fresh data is, and trace lineage across pipelines in either direction, upstream or downstream. A sample request from its listing is "How many active users signed up last month?"